Waterfall Enrichment is a FullEnrich service, described in FullEnrich's Claude marketplace listing, that looks up contact details by querying third-party contact-data providers in sequence. Which providers are queried depends on the provider selection that the customer has configured. ContactOut, Wiza and Hunter are among the published examples of such providers. These three names are given as examples and are not presented as the full list.